**`--append-system-prompt` and `--system-prompt-file` in Claude Code**

`--append-system-prompt` became usable in Claude Code's interactive mode with version 1.0.51 on July 11, 2025; until then it had worked only with `--print`/`-p`, the flags for print mode. `--system-prompt-file` was a new option in version 1.0.55, released on July 23, 2025. Its purpose was to override the system prompt, and it applied in print mode.